Two engineers at a language-learning company spent months refining prompts for an assistant that reviews pull requests and carries out small refactors. Those prompts were written for Claude Sonnet 4.6, and the engineers have blocked out a sprint to rewrite them all before trying a newer model.

A full rewrite is probably the wrong first step if the target is Claude Sonnet 5. Claude Sonnet 5 performs well out of the box on existing Claude Sonnet 4.6 prompts, and its particular strengths are coding and agentic tasks, which matches what this assistant does. The engineers can run their current prompts unchanged on Claude Sonnet 5, review the results, and then tune only what needs it. Response length, effort level and thinking defaults are among the behaviors that most often require tuning on Claude Sonnet 5.